Sofia made a set of launch graphics with Claude Design and told her brand lead and growth lead to take a look. Both replied that they can't open it. Her fallback is to send screenshots and collect feedback by email.

The cause is simple: other people can't open a Claude Design design until it has been shared. Sofia clicks **Share**, adds the two leads and gives them edit access. From then on they can work on the design with her directly in Claude, so the review happens in one place. Each lead can either edit the design directly or leave a comment asking Claude to make the change. A comment meant for Claude needs **Send to Claude** checked before it is posted.